**Upgrade note: what `@anthropic-ai/sdk` 0.121.0 means for a streaming tool runner**

This note is for TypeScript projects that call the beta tool runner, `client.beta.messages.toolRunner`, with `stream: true`. The runner loops over Claude's turns and executes the tools that Claude calls. Each turn's `stop_reason`, the reason generation ended, is available after `finalMessage()`.

**Before 0.121.0.** When a turn ends with a tool input cut off, these releases run that turn's tools anyway. Schema validation is an unreliable defence here. A `betaZodTool` has every input checked against its Zod schema before `run` is called, which catches missing or mistyped fields, yet a truncated input can still satisfy the schema. A `betaTool()` defined with JSON Schema gets no runtime validation at all, and its `run` must check its own input.

**From 0.121.0.** The runner resumes `pause_turn` itself. A `pause_turn` on a turn that carries a tool call is not grounds for stopping.

**The rule to apply on every turn.** Stop on `refusal` or `schema_enforcement_failed`. If the turn contains a tool call, also stop on anything other than `tool_use` or `pause_turn`. Inside the outer loop, `for await (const messageStream of runner)`, the test can be written as one condition:

```typescript
const message = await messageStream.finalMessage();
const reason = message.stop_reason as string;
const hasToolUse = message.content.some((b) => b.type === "tool_use");
if (
  reason === "refusal" ||
  reason === "schema_enforcement_failed" ||
  (hasToolUse && reason !== "tool_use" && reason !== "pause_turn")
) {
  break;
}
```

A text-only answer that hits `max_tokens` falls through this condition on purpose. The runner simply returns the truncated text as the final message.